**Q: I thought the Anthropic Education Report was a single study about college students. Are there others?**

There are several. Claude Academy's "Collaborating with AI" collection includes four Anthropic Education Reports, and the student study is only one of them:

- "The AI Fluency Index" measures 11 observable behaviors across thousands of Claude.ai conversations.
- "How people check Claude's work" draws on answers from 129 Claude Academy participants.
- "How university students use Claude" looks at academic work through real conversations rather than surveys.
- "How educators use Claude" covers research on 74,000 educator conversations.

Each full title begins with "Anthropic Education Report:", so the one you remember is listed as "Anthropic Education Report: How university students use Claude".